**Letting Claude Code requests through a firewall in front of an LLM gateway**

If a web application firewall rejects Claude Code sessions with an HTML `403` before they reach the LLM gateway, request-body inspection has to be turned off for one route: the gateway's `/v1/messages` path. Which rule needs the exemption depends on the product in use. Teams running nginx with ModSecurity should look at the OWASP CRS body rules for cross-site scripting. On AWS WAF, the managed rule in question is named `CrossSiteScripting_Body`.